**Subsession and file transfer classes**

`ISubSessionKit`, `ISubSessionUser`, `ISubSessionUserHelpRequestHandler` and `IZoomVideoSDKSubSessionParticipant` are the subsession classes of the Zoom Video SDK for Windows. In order, they are the subsession kit, the subsession user, the help request handler and the subsession participant. `IZoomVideoSDKFileTransferBaseInfo`, `IZoomVideoSDKSendFile` and `IZoomVideoSDKReceiveFile` form the file transfer group, covering file transfer base info, the send file interface and the receive file interface. Both groups appear in the Windows API reference of the partner-built Zoom plugin in Anthropic's knowledge-work-plugins repository.